The Supplemental Anthropic Interviewer Privacy Policy lets Anthropic process Study Participation Data, the information collected from participants in its studies, surveys, or interviews, to provide service updates and communications and to promote its Services, including by direct marketing. Three legal bases apply: contract (where necessary to perform a contract with the participant), consent (where requested for a specific communication), and legitimate interests.